Suppose a Model Context Protocol (MCP) client wants to learn when a server's tool list changes and when `file:///project/config.json` is updated. Under version 2026-07-28 it opts in to both through a `notifications` filter, setting `toolsListChanged` to `true` and listing the file's URI in `resourceSubscriptions`. That filter travels, next to a `_meta` object, in the `params` of a `subscriptions/listen` request:

```json
{ "jsonrpc": "2.0", "id": "listen-1", "method": "subscriptions/listen",
  "params": {
    "_meta": {
      "io.modelcontextprotocol/protocolVersion": "2026-07-28",
      "io.modelcontextprotocol/clientInfo": { "name": "ExampleClient", "version": "1.0.0" },
      "io.modelcontextprotocol/clientCapabilities": {}
    },
    "notifications": {
      "toolsListChanged": true,
      "resourceSubscriptions": ["file:///project/config.json"]
    }
  }
}
```